A second-grade teacher with no technical background has been put off by software that shows cryptic messages about scripts and files. She wants to know what she will see while her leveled worksheets are being made.

The `k12-lesson-differentiation` skill in Claude for Teachers starts from the premise that the teacher reads every line, including text beside tool calls. Between tool calls, Claude is told either to say nothing or to speak in teacher language. That means naming what she is getting: the differentiation plan and the three tier documents. Tool names, file names, "JSON", "artboards" and "rendering" are never to appear.

The phrase "Word document" is reserved for the Word path, and otherwise the wording is "your documents" or "pages". Errors follow the same rule. Claude is told to say that the documents couldn't be made, not that a script or JSON failed.